In a Binder Gauntlet run, as the skill's guide describes it, Claude writes every output file to the user's working folder or work volume and writes nothing back to the `anthropics/life-sciences` repository. The machine or image, the weights, the volume and the jobs remain the user's. On a cluster, the session creates objects only in the namespace the user names, and it labels everything it creates so that it can remove only those objects. The cluster rules are in `cluster/README.md`.